A translation agency runs its agent in a self-hosted sandbox and wants it to look up approved terms in a paid glossary service. The developer's first idea is to copy the service's key into the container.

Claude Managed Agents can do this without the container ever seeing the key. Vault `environment_variable` credentials are not yet supported in self-hosted sandboxes, so the authenticated call moves to the agency's side. The agent template declares a custom tool with a `name` and an `input_schema` and no credentials, shown here in TypeScript:

```ts
tools: [{ type: 'custom', name: 'glossary_lookup', input_schema: { /* term */ } }]
```

When the agent wants a term, it emits `agent.custom_tool_use`. The orchestrator, meaning the agency's process that reads the session's SSE stream, makes the glossary request itself with its own key if the call is allowed. It then responds with a `user.custom_tool_result` event.